**"Import from project" in Claude Cowork**

"Import from project" builds a new Cowork project out of an existing Claude chat project. Selecting it shows a "Search projects in Chat…" field, whose drop-down lists recent projects and which can also search all of them. After picking one, name the new Cowork project and choose where on your computer to save it. Clicking "Create" transfers the files and instructions. Bulk upload is not supported.